**Why "Sales were mixed" fails as a finding**

A line such as "Sales were mixed" tells a business owner nothing. A useful finding identifies the particular record or group and attaches the figure, and a good summary also says how long a trend has lasted and what to do next. In one sample, Portland's USD 6,100 is down 22% year over year, the drop is "four weeks running now", and the suggestion is to look at staffing or local competition. That sample is the "Monday operating pack", which the report-builder skill's output template in Anthropic's small-business plugin uses to show Claude this standard.